Order is what makes a tool deniable in Go: ask for approval, and only afterward act. The permission check has to withstand parallel calls too, as handlers in one turn run concurrently.

```go
type SendEmailInput struct {
    To string `json:"to" jsonschema:"required"`
}

sendEmailTool, err := toolrunner.NewBetaToolFromJSONSchema("send_email", "Send an email",
    func(ctx context.Context, input SendEmailInput) (anthropic.BetaToolResultBlockParamContentUnion, error) {
        if !approved(input.To) {
            return anthropic.BetaToolResultBlockParamContentUnion{}, fmt.Errorf("denied by the user: %s", input.To)
        }
        if err := sendEmail(input.To); err != nil {
            return anthropic.BetaToolResultBlockParamContentUnion{}, err
        }
        return anthropic.BetaToolResultBlockParamContentUnion{
            OfText: &anthropic.BetaTextBlockParam{Text: "sent to " + input.To},
        }, nil
    },
)
```

The application supplies both helper functions. The constructor that turns this handler into a tool for the Claude API SDK's beta tool runner is `toolrunner.NewBetaToolFromJSONSchema`.